**When to add an MCP prompt**

An MCP prompt is a saved message on an MCP server, and it fits any message that people send often. People pick it in Claude Code or the Claude app instead of retyping it, so nobody leaves out a detail. A team's weekly request is a good case: "Book a room for our team meeting next Monday at 10 a.m." The prompt itself changes nothing. After it is sent, Claude calls the tools it needs, here `find_available_rooms` and `book_room`.